**Cleaning up tool entries before sending a definition to Bedrock**

A 400 response can come from a leftover line that looks harmless: an entry that disables a tool. This happens when an agent definition written for the Claude API is reused with Claude Managed Agents on Amazon Bedrock, which is in beta. Two tools don't exist there, and merely naming one in the `configs` list of the agent toolset (the built-in tools) causes the rejection, whether the entry enables or disables it. The two names to omit completely are web search and web fetch.